**Q: I've wired up MCP servers in the Messages API before. Is the setup identical in Managed Agents?**

No, the two Claude Platform products handle Model Context Protocol (MCP) servers differently. With the Messages API, the beta MCP connector is configured per request: every call passes `mcp_servers` plus a matching `mcp_toolset` in `tools`, and an OAuth token, if needed, goes in the server entry's `authorization_token` field.

Managed Agents splits the job in two. You declare the MCP servers on the agent itself, and each session supplies the credentials by referencing a vault. Because the session points to the vault, secrets stay out of the agent definition.